`~/Library/Caches/claude-hostloop-plugins` is the folder on Macs where copies of plugins that were last used before January 15 stay until March 15. Claude Desktop v20.24353.0 (2027-01-05) made this change for third-party (3P) deployments. If a user misses files that they kept in a plugin's folder, this folder is the place to look.